A retailer runs its inventory MCP servers on a shared internal network that also holds many unrelated machines. While deploying an MCP tunnel for Claude Enterprise on Docker Compose, the engineer worries that the stack's proxy could be tricked into sending requests to hosts nobody meant to expose.

That attack is server-side request forgery, and the proxy config has a setting to protect against it: `upstream.allowed_ips` in `config/mcp-proxy.yaml`. Set it to the narrowest IP ranges that cover the servers the tunnel routes to. The reference config lists `10.0.0.0/8`, but if all of the retailer's routed servers sit in one small subnet, a tighter range fits:

```yaml
routes:
  inventory: http://10.0.12.7:9000
upstream:
  allowed_ips:
    - 10.0.12.0/24
```